**What's a safe minimum for `ReviewExpiryDays`? Surely an open case won't expire while we're still answering it.**

It will. In an Enterprise Frontier Safeguards (EFS) bucket, a file expires even if its review is incomplete, so pick at least 8 days more than the time to respond to a case; ask Anthropic for that time.

The setting defaults to 2555 and goes up to 9999, counted from when a file is written or replaced. It covers cases, summaries, notices, your responses and every object whose name starts with `review-`; summaries expire after `TranscriptsExpiryDays` if that is shorter. An expired, replaced or deleted file remains as a noncurrent version for the same number of days again (at most 3 for a summary) unless you delete all its versions. Lowering the number also affects existing files: older ones can expire and earlier versions can be removed.